**Skills as the successor to custom commands in Claude Code**

Skills, which are `SKILL.md` files holding instructions, knowledge, or a workflow, are the recommended successor to custom commands in Claude Code. Either of these files creates `/deploy`, and the two work the same way:

```
.claude/commands/deploy.md
.claude/skills/deploy/SKILL.md
```

Existing command files continue to work, so moving them isn't required.